**Q: Smallest way to make a Word file with the `docx` JavaScript library and save it?**

Create a `Document`, then pass it to `Packer`, the class that turns it into file data. The docx-js.md tutorial in Anthropic's Resume Generator demo (claude-agent-sdk-demos repository) shows this pattern:

```javascript
const doc = new Document({ sections: [{ children: [/* content */] }] });
Packer.toBuffer(doc).then(buffer => fs.writeFileSync("doc.docx", buffer)); // Node.js
Packer.toBlob(doc).then(blob => { /* download logic */ }); // Browser
```

The `Document` takes a `sections` array, and each entry holds its content in `children`. Saving depends on where the code runs. In Node.js, `Packer.toBuffer(doc)` produces a buffer that `fs.writeFileSync` writes to disk as `doc.docx`. In the browser, `Packer.toBlob(doc)` produces a blob, and your own download logic follows it.